# Worked examples: applying the MCP AI Contribution Policy

Each case below applies the AI Contribution Policy of the Model Context Protocol (MCP) project to an ordinary situation.

## Case 1: the long bug report

Dana finds a bug in an MCP reference server and asks an agent to write it up. The agent returns several screens of text. Dana pastes it unchanged into a new issue and adds a line saying AI wrote it.

**Outcome:** prohibited. The issue is AI-generated, overly verbose and not human-edited, and the project treats such issues as spam. The added line does not help, because this prohibition holds whether or not AI use is disclosed.

## Case 2: the generated illustration

Ravi wants to make a proposal more appealing, so he generates an image with an AI tool and labels it as AI-made.

**Outcome:** prohibited. The project bars posting AI-generated multimedia and regards its spaces as the wrong place for it. Switching to an AI-generated video or audio clip would fail in the same way, since the rule names images, audio and videos and is not limited to those. The label makes no difference.

## Case 3: the maintainer's feature

Mei, a maintainer, uses an AI agent to implement a feature and wonders whether her role lets her leave that out of the pull request description.

**Outcome:** the AI use is allowed, and the disclosure is still required. Maintainers and trusted collaborators may use AI in contributing to MCP projects because they have been vetted for deep understanding of the project and for the domain expertise needed to steer AI agents well. They remain under the same disclosure policy, so Mei states that she used the agent.